A print shop's developer has a Python tool that queues label jobs from some text and a number of copies. She described the inputs as `{"text": str, "count": int}`, but she wants the description itself to say that the count can't be negative and that only the text is mandatory.

For complex validation like this, the Python Agent SDK's `tool()` decorator accepts a JSON Schema dict as its `input_schema`, in place of the simple type mapping:

```python
from typing import Any
from claude_agent_sdk import tool

schema = {
    "type": "object",
    "properties": {
        "text": {"type": "string"},
        "count": {"type": "integer", "minimum": 0},
    },
    "required": ["text"],
}


@tool("queue_label", "Queue a label print job", schema)
async def queue_label(args: dict[str, Any]) -> dict[str, Any]:
    return {"content": [{"type": "text", "text": f"Queued {args['text']}"}]}
```

`"minimum": 0` sets the lower bound on `count`, and the `required` list names only `text`. The simple mapping remains the recommended form when no such rules are needed.